By mistake, Omar removed a note in which his property-management agent had collected a building's maintenance quirks. The request succeeded, and he now wants to know whether any record of the note is left or whether its whole history disappeared with it.

On the Claude API on Amazon Bedrock, the beta Delete a Memory endpoint (`DELETE /anthropic/v1/memory_stores/{memory_store_id}/memories/{memory_id}`) deletes the memory but doesn't delete its versions. The List Memory Versions endpoint still returns those versions while they are retained, so that is the call for Omar to make.

Two conditions limit how long this works. Each version is kept for at least the version retention period, counted from when that version was written, not from when the memory was deleted. The exception is deleting the memory store itself: the retention guarantee doesn't hold once the store is deleted. Omar leaves the store in place while he looks through the versions.